Non-Owner members of a Claude Team or Enterprise plan, meaning members who don't hold an Owner role, go through an organization Owner to have their account removed. The member contacts an Owner and asks for the removal. Being removed from the organization doesn't delete the member's account or data; permanent deletion requires an Owner or Primary Owner to make a separate request to Anthropic Support.